Some inbound messages should be checked before anyone answers them. A fictional case: a sender asks the owner to pay a deposit to a new account today, and the sending domain is one letter off. No reply is drafted, and the owner is pointed to the phone number on file to verify the request. Anthropic's Small Business plugin reports such messages, with the on-file channel to verify by, in the "held, no draft" section of its speed-to-lead digest.